**New to Claude Managed Agents here. I made a pile of test sessions in Java while experimenting. What's the call to get rid of one?**

Pass the session's ID to `delete` on the beta `sessions()` service of the Anthropic Java SDK:

```java
client.beta().sessions().delete(session.id());
```

In this line, `session` is the object you got back from `client.beta().sessions().create(...)`, and `client` is your SDK client, for example one built with `AnthropicOkHttpClient.fromEnv()`.

A session is a different object from the agent and the environment it was created with. Agents are persistent: you create one once, store its ID, and reference it from later sessions. Environments have a delete method of their own, `client.beta().environments().delete(...)`, which works only when no sessions reference the environment.